# Troubleshooting: `/ship` or `/steward` can't use the GitHub CLI

In Claude Code, `/ship` opens a pull request and keeps working on it from your session, and that ongoing work is called a watch. `/steward` starts a watch on a pull request that's already open. Both commands reach GitHub through the GitHub CLI, `gh`, and these messages show that `gh` isn't ready.

**`GitHub CLI (gh) isn't installed` or `GitHub CLI (gh) isn't signed in`**
Install `gh`, sign in from your shell, and run the command again:

```bash
gh auth login
```

**`Claude Code can't find GitHub CLI (gh)` on native Windows**
Install the GitHub CLI if you haven't. Quit Claude Code and also the terminal, editor, or app that it runs in. Open a new terminal, run `gh auth login`, start Claude Code, and run the command again.

**`gh couldn't tell me about a pull request here`**
The words in parentheses say what failed. To read the error from `gh` itself, run this in your shell:

```bash
gh pr view
```

One cause is that no remote in your checkout is on a GitHub host that `gh` is signed in to. On GitHub Enterprise, sign in to that host:

```bash
gh auth login --hostname HOST
```

**`I can't watch the branch with git alone` or `I can't watch this branch:`**
None of the checkout's remotes is on a GitHub host where `gh` has a sign-in. GitHub Enterprise users run `gh auth login --hostname HOST` and then repeat the command. On another host, the message or the lines above it name the fix, such as pushing the branch first.